**Where do I download the screen captures from a finished computer use run?**

*I want to replay what Claude saw yesterday. Is there an Anthropic endpoint that returns the images and files?*

Look in your own systems. The computer use tool is a client-side tool: your application executes Claude's screenshot, mouse and keyboard actions, so screenshots and files are captured and stored in your environment, not by Anthropic. To replay a run, have your application save the captures as it takes them.

Anthropic processes the screenshot images and action requests in real time as part of the API call, and its API data retention terms govern those requests. Because your application controls where and how the data is stored, the tool is eligible for zero data retention (ZDR), with restrictions that apply to Covered Models.